**Q: I need to convince my team to put our prompts on the MCP server. What do we gain?**

Defining prompts, meaning pre-built instruction templates, on a Model Context Protocol (MCP) server brings four main benefits:

- **Consistency:** users get dependable results each time they run the prompt.
- **Expertise:** your domain knowledge can be written into the prompt itself.
- **Reusability:** several client applications can draw on the same prompts.
- **Maintenance:** a prompt lives in one place, so a single update improves every client.

The last two are especially relevant if you support more than one client application. When you refine a formatting prompt on the server, each client that uses it benefits from that one edit.